Priya tests her team's servers from a throwaway container each morning, and each morning the OAuth tokens and environment values she entered the day before are gone. She suspects a bug and has started pasting them in from a scratch note.

The MCP Inspector (v2), the developer tool she runs from its Docker image, is behaving as designed. A container has no OS keychain, and she mounts no volume on `/home/node/.mcp-inspector`. In that setup the Inspector holds its secrets in memory for the session only, and they are lost when the container exits.

If re-entering values each session is acceptable, she can leave things as they are, and the secrets never reach a file. Mounting a volume on `/home/node/.mcp-inspector` moves them into a `secrets.json` file on that volume, which is plaintext unless she supplies a key.